Devon handles marketing for a regional bike shop whose site lives in Framer. This week he needs a new page for a winter sale that matches the rest of the site, a tidier layout on the home page, fresh wording on the services page, and new entries in one of the site's CMS collections.

The Framer plugin in the Claude marketplace covers each of those jobs, according to its listing. It can create pages using the site's existing styles and components, which suits a sale page meant to look like the others. It can adjust layouts, update copy, and manage CMS collections. To use it, Devon connects his Framer account, shares the project link, and describes each change he wants in his chat with Claude.